**Q: I changed my widget's HTML and restarted my MCP server, but the chat still shows the old version. Did my edit not save?**

The stale view can come from the host rather than from your edit. The `build-mcp-app` skill in Anthropic's `mcp-server-dev` plugin lists this symptom, edits to an MCP-app widget not appearing after a server restart, and attributes it to the host caching UI resources. The host is the application that displays the widget's iframe. The fix the skill gives is to quit the host fully, with ⌘Q or Alt+F4, and then relaunch it.